**`schema_enforcement_failed` showed up on the last message from my Claude tool runner. Meaning? Next step?**

It means the response didn't match your schema. This is rare, and models later than Claude 5.5 can flag it with that stop reason. The SDK tool runner (beta) exits its loop when it sees it, unless your code changes the messages during that turn, so the final message is the place to check.

To retry, create a new runner whose messages omit the failed turn. If you use a JSON output format, be ready for a different symptom: the runner can raise a parse error instead.